More tool calls per response is a goal that developers on the Claude API can pursue through wording. An instruction in the system prompt can ask for independent operations to be invoked together, and an individual user message can request parallel calls for the task at hand. Either route makes parallel tool calls more likely, on every Claude model. Both are forms of targeted prompting.